**Google Drive files in a Claude project**

Google Drive is one source of content for a Claude project's knowledge base, the collection of documents Claude references in all of that project's chats. Drive files are added from the same "Add" or "+" menu used for uploads, under conditions: Drive must already be connected, and the project must be private. On Team and Enterprise plans there is an earlier step, since an Owner has to enable it first.